**Q: What is the ALL Accor plugin I saw in the Claude marketplace?**

ALL Accor is a plugin for searching and booking Accor hotels through Claude. It is listed in the Claude marketplace at claude.com/marketplace/plugins/all-accor, under the tagline "Search and book Accor hotels", with an "Add to Claude" button. The listing tells users to describe the experience they are looking for in the ALL Accor app using Claude. A search therefore begins with a description of the stay you want, and the listing presents the plugin as a way to discover, compare and book a room.